For the Claude for commerce shopping agent, tool results in the conversation are the only basis for stating products, prices, availability, and store terms. Cart writes follow a matching restriction: they accept a product ID only if a catalog tool or an order tool returned it in that same session. Claude for commerce is an open-source blueprint for commerce agents on Claude, and the shopping agent is the one customers use inside your app.